**Picking a legal number for the advisor cap in Python**

Any cap on advisor output has to fall between two limits: no lower than 1024 tokens, and no higher than the output cap of the chosen advisor model. Going over the upper limit gets a 400 error. The number goes in the `max_tokens` key of the advisor tool definition, a beta Messages API tool that pairs the executor model with a more intelligent advisor. Here is the minimum value in Python:

```python
tools = [{"type": "advisor_20260301", "name": "advisor", "model": "claude-opus-5-6", "max_tokens": 1024}]
```

Anthropic's recommended starting value is 2048.